**Q: Figuring out who to approach for grants eats my week. Can Claude find funders, or only foundations?**

It looks beyond foundations. The `/funder-and-grant-research` skill, in the Claude for Nonprofits plugin for Claude Cowork, finds foundations, companies, agencies and individual donors that give to causes like yours. Claude reviews your documents before it asks you any questions. It also finds open grants you can apply for and cites each funder's website for the eligibility requirements and deadline. When it can't confirm a deadline or a grant amount, it tells you. Confirm each deadline on the funder's website before planning around it, since deadlines and priorities change.